Managing who an end customer is and sending that customer's prompts are handled by different Python clients when a platform runs Enterprise Frontier Safeguards (EFS, beta) on Claude Models on Google Cloud (Google managed). Profile creation and status lookups run on `anthropic.Anthropic()`. Messages need more preparation: install the SDK's Google Cloud support, take the platform's project ID, and pick a region in which a bucket was saved, such as `us`. Those values construct the messaging client, `AnthropicVertex`:

```python
from anthropic import AnthropicVertex

project_id = "my-project"
client = AnthropicVertex(project_id=project_id, region="us")
```